**Q: Partway through a message thread, can I opt into another beta feature by adding a value to `anthropic-beta`?**

Not within the same thread. The set of `anthropic-beta` values is one of the fixed fields of a Messages API message thread (beta header `message-threads-2026-08-12`), meaning it must be identical on the create request and on every continue request. The complete list of fixed fields is:

- `model`
- `tool_choice`
- `thinking`
- `mcp_servers`, apart from each server's authorization token
- `context_management`
- `output_config`
- the `skills` inside `container`
- top-level `cache_control`
- the set of `anthropic-beta` values

A different value for any of them gets a 400 `thread_fingerprint_mismatch`. To use the extra beta, send the full conversation in a new create request and carry on in that new thread.